**Q: Just created a transaction in TRES Finance and it's backdated. How do I link straight to that one row so it shows right away?**

Set `transactionHash` together with `dateType=All%20time`. The tres-ledger-link skill, part of the TRES Finance plugin for Claude Code, gives this combination for pinning a single just-created transaction, so that a pending or backdated row shows immediately in the ledger's Transactions tab. Leave `fromDate` and `toDate` out, because the skill says not to include them with `All%20time`.

With `<subdomain>` as your organization's subdomain and `<hash>` as the transaction's hash, the link is:

```
https://<subdomain>.tres.finance/ledger?transactionHash=<hash>&dateType=All%20time
```